An associate at a growth equity firm spends her day moving between her AI assistant and a separate market database, and she wants private company research to sit inside the assistant itself. The Claude marketplace has a listing for this: PitchBook Premium, at claude.com/marketplace/plugins/pitchbook. Its tagline is "PitchBook data, embedded in the way you work." The listing brings PitchBook's private capital market intelligence into Claude, and PitchBook describes that intelligence as industry-leading. It is meant for PitchBook clients. To set it up, she opens the PitchBook Premium page and selects the "Add to Claude" button, which opens in a new tab.